**Q: We've got a big pile of manual cases in Qase and limited time to automate them. How would the Quality Supervisor plugin help us choose where to start?**

Use its `prioritizing-automation-candidates` component. The Claude marketplace listing for Quality Supervisor says that it ranks a Qase project's manual test cases by how much manual QA time automating them would save. Time saved is the ranking criterion that the listing names.

It also recommends the layer at which to automate each case. The listing gives three layers: e2e (end-to-end), API and unit. You therefore get both an order for the manual cases and a suggested layer for each one.